Create Plugin is the Claude Plugins API endpoint that adds an organization-owned Plugin and stores its first version in a single request:

```
POST /v1/organizations/plugins
```

The body is `multipart/form-data`. It carries the version's files under `files[]`, and it can also carry two optional fields, `marketplace_id` and `release_notes`. The Plugins API serves Claude Enterprise organizations only, which excludes Claude Platform (Claude Console) organizations and organizations with HIPAA readiness enabled.